After a night spent reading logs to follow one purchase through several applications, an on-call developer asks a colleague whether anyone has reported shortening that chore. T-Mobile Chief Information Officer Jeff Simon did, in Anthropic's December 17, 2026 article about the company's use of Claude. "Before we started working with Claude, tracing issues through a transaction flow would commonly take hours, if not days," Simon said. "They would have to manually go through logs, trace systems, transactions, but now using Claude and AI, we're able to do that in minutes." His comment appeared in the article's description of MIRA, T-Mobile's system in which Claude-powered agents search systems and code for a root cause and write a proposed fix that an engineer reviews and approves before it ships.